A developer maintaining a study-helper app notices that some items offered by a Model Context Protocol (MCP) server are ordinary web addresses, while others begin with `file:///`. He asks himself whether the web ones really need to travel through the server.

They don't have to. MCP resources are identified by URIs, and the usual way to get their contents is a `resources/read` request. The MCP 2026-07-28 specification adds an alternative: when the scheme of the resource's `uri` is `https://`, the client may fetch the resource directly from the web.

His app can check the scheme before loading. For an `https://` URI it may either download the content itself or send `resources/read`, since direct fetching is optional. For a URI such as `file:///project/src/main.rs`, that alternative doesn't apply, and the app sends `resources/read`.